**Which model answers Claude's advisor calls in Claude Code**

Claude Code has a server-side advisor tool that Claude can call during a session, and a chosen model supplies the answer. No model is chosen out of the box, which means the advisor starts out off. The choice lives in the settings key `advisorModel`: set it to name the answering model, or remove it to switch the advisor off. Anyone planning to rely on this feature should know that Anthropic has deprecated the advisor, and January 2027 is when it begins turning off.